**Worked example: swapping and cleaning a restored database on Docker Compose**

An operator is rolling back self-hosted Claude Managed Agents. Her backup was taken on release 0.20.0, she has loaded it into the `_restored` database, and only the `postgres` service is running. She works in the old release's Compose directory.

First she renames both databases. The restored one inherits the live name, which keeps her connection settings valid, and the previous one remains on disk with an `_upgraded` suffix. She follows with `ANALYZE` to rebuild PostgreSQL's query-planning statistics.

```bash
docker compose exec -T postgres sh -c 'psql -U "$POSTGRES_USER" -d postgres \
    -c "ALTER DATABASE $POSTGRES_DB RENAME TO ${POSTGRES_DB}_upgraded" \
    -c "ALTER DATABASE ${POSTGRES_DB}_restored RENAME TO $POSTGRES_DB"'
docker compose exec -T postgres sh -c 'psql -U "$POSTGRES_USER" -d "$POSTGRES_DB" -c ANALYZE'
```

Her team replaced the key that signs workers' tokens after the backup, so the restored database holds the earlier key. Deleting it makes the server create a new one at startup:

```bash
echo "DELETE FROM store_config WHERE key = 'worker_token_key';" \
 | docker compose exec -T postgres sh -c 'psql -U "$POSTGRES_USER" -d "$POSTGRES_DB"'
```

Backups from 0.20.0 onward can carry work that restarts with the server. A colleague archived a scheduled deployment after the backup, but it would still run on its backed-up schedule. She pauses every scheduled deployment:

```bash
docker compose exec -T postgres sh -c 'psql -U "$POSTGRES_USER" -d "$POSTGRES_DB" \
    -c "UPDATE deployments SET paused = TRUE, next_run_at = NULL WHERE archived_at IS NULL AND NOT paused RETURNING id"'
```

She saves the printed list of paused IDs, then turns to ending unwanted workflow runs before she starts the server.